**Do Security posture reads leave a trace?**

*It's a GET request to the Compliance API, so I assume nothing gets logged when I read an organization's posture results.*

A read does get recorded. A request to `GET /v1/compliance/organizations/{organization_id}/security_posture` records one `compliance_api_accessed` activity. This holds for either kind of key: a key for the parent organization, which can name any linked organization, or a key for a single organization on Claude Enterprise, which can name only that organization.

The activity is recorded once the request passes the key, scope and version checks without a query parameter, whether it succeeds or fails. Each call reads one organization, so a job that reads five linked organizations with five such requests records five activities.